**In a pull request description, what wording should I use for a Claude API speed change that looks harmless but hasn't gone through our eval?**

Call it "least likely to change the answers", and name the check that would confirm it. Avoid "free" and "safe": both claim something that only an eval result can support, and an unchanged bill tells you about dollars, not about answer quality.

A description could read: "Enables caching for this request. Of the options considered, this one is least likely to change the answers. Running the project's eval on the current and changed setups would check that." If you have timed the change but not evaluated it, tag it "quality not checked". The tag "measured" is reserved for changes that were both timed and checked on the eval.